**Troubleshooting: token costs rose after adding progressive discovery to an MCP host**

*Symptom.* A Model Context Protocol (MCP) host now loads tool definitions on demand and drops servers it has finished with, yet conversations cost more tokens than expected.

*Likely cause.* Most model providers cache the prompt prefix, and that prefix includes the `tools` array. Any addition or removal of tool definitions in the middle of a conversation invalidates the cache. The miss that follows can cost more tokens than the removed definitions were taking up.

*Where it tends to appear.* Hosts that use dynamic server management are exposed, since that pattern keeps a registry of servers with high-level descriptions, connects one only when the model needs its capabilities, and disconnects those no longer relevant. A host that disconnects after every turn changes the tool list repeatedly.

*Fixes.*

- Append newly discovered definitions after the cache breakpoint, and do not re-sort the `tools` array.
- Alternatively, send every call through one stable `call_tool({name, args})` meta-tool, so that the array stays the same throughout.
- Move server disconnection to conversation boundaries and stop doing it per turn.
- Check the provider's own caching documentation.

*A different cache, easily confused.* The host should also memoize tool definitions on its own side once they are fetched, so that re-injecting one needs no further `tools/list` round trip. That host-side cache saves requests to the server and is separate from the model's context, while the prompt cache depends on what is in the `tools` array.